Letting AI agents carry out full multi-step threat hunts over an organization's whole security environment is the purpose of agentic search, which Vega said it was shipping next at the time of its Claude case study. Eli Rozen, CTO of the cybersecurity startup, also gave three recommendations there: pick the right model for each task rather than defaulting to the largest, measure quality rigorously in production, and build durable platform capabilities that outlast any single foundation model.